Developers who want Claude to work with MCP-compatible tools and services, but do not want to write their own Model Context Protocol client, can reach MCP servers straight from the Messages API. The Claude API feature that makes this possible is the MCP connector. Tool calling is among the features it supports, and it is available in beta.